**Q: How bad does it get if every turn on Claude Fable 5.1 just misses the 5-minute prompt cache window?**

In Anthropic's 20-issue triage job on Claude Fable 5.1 (August 26, 2026, launch prices), pausing 6 minutes at every turn took a session on the 5-minute cache from $2.42 to $22.89 USD. Mean cost per session:

| Schedule | 5-minute | 1-hour | 5-minute + keep-alive |
| --- | --- | --- | --- |
| No pauses | $2.42 | $3.09 | $2.29 |
| 10% of turns paused 6 minutes | $4.50 | $2.96 | $2.36 |
| Every turn paused 6 minutes | $22.89 | $3.01 | $2.62 |

Keep-alive means sending a `max_tokens: 0` request on the unchanged prefix every 4 minutes. It was the cheapest setting in all three schedules.